A grant writer at a nonprofit knows that last year's program report is somewhere in the organization's cloud file storage. He needs to find it, confirm it is the right document and pull out a few points for a new application.

If the files are in Box, the Box interactive connector in Claude covers each step. Anthropic announced it on January 26, 2026 among the interactive connectors, which bring tools into the Claude conversation through MCP Apps. He searches for files, previews documents inline to check he has the right one, then extracts insights and asks questions about the content. All of it happens in the chat, without switching tabs. Setup is at claude.ai/directory, where apps are connected under the "featured" section.